**The proof endpoints gave me base64, so I ran a base64 decode on a hash tile too, and it failed. What am I missing?**

Hash tiles are not encoded as text. In the Access Transparency transparency log (beta, Compliance API), `GET /v1/compliance/transparency_log/tile/{level}/{index}` responds with `application/octet-stream`: raw 32-byte SHA-256 hashes, concatenated. Slice the body every 32 bytes, so a 96-byte body contains three hashes.

```python
hashes = [body[i:i + 32] for i in range(0, len(body), 32)]
```

These tiles serve clients that follow C2SP tlog-tiles, an open specification for serving a log as signed checkpoints plus static tiles. Such clients fetch hash tiles and compute proofs themselves. The base64 strings you saw belong to the JSON responses of the inclusion and consistency proof endpoints.